A department's central IT office supplies a writing package named `acme-skills` to all its bureaus. The maritime bureau wants its own edition, with different terminology, for its staff alone.

Claude for Government supports this because plugins are added at one of two levels, tenant or organization. Plugins that the tenant adds flow to every organization and appear on each organization's **Plugins** card under **From levels above**. The bureau's organization owner sees `acme-skills` there.

A plugin that an organization adds with the same name takes priority over the tenant's for that organization's members. The owner therefore keeps the name in the manifest, `.claude-plugin/plugin.json`:

```json
{"name": "acme-skills", "version": "1.0.0", "description": "Maritime writing skills"}
```

She uploads the archive with **Add plugins** on her organization's **Plugins** card. If a tenant administrator has locked the plugin list, it is read-only for organizations.